`client.user_profiles.create(...)` is the Python SDK method that creates a user profile on the Claude API, and `client.userProfiles.create(...)` is the same method in the TypeScript SDK. A user profile represents one end customer, so that the customer's requests can be attributed to it. The Python form looks like this:

```python
profile = client.user_profiles.create(
    name="Example Corp",
    access_type="passthrough",
    external_user_details={"reference_id": "cust-123"},
)
```